**Why did `linked_billing_required` appear right after I published my app?**

*I linked our own organization to our Linked billing app, and billing through that link worked throughout testing. After publishing, the same requests fail.*

This happens when Anthropic has limited your organization to billing customers. Under that limit, a link between a Linked billing app and the organization that owns it works only while the app's status is **Testing**, the unpublished state shown on the Claude Console's OAuth apps page. Once you publish, requests billed through that link get `linked_billing_required`. The trigger is publishing itself, so don't count on the link to your own organization lasting until the app reaches **Active**. Linked billing is part of Claude Platform OAuth, in beta.